**Troubleshooting: a slow tool call closes as soon as the job starts (async tools, Claude Messages API)**

*Symptom.* An agent on `claude-opus-5-6` has a custom `run_tests` tool that takes minutes. The application acknowledges the call at once and plans to report the outcome later, but the conversation shows the call as already ended.

```json
{ "type": "tool_result", "tool_use_id": "toolu_01", "content": "Started job 12. The tests are still running." }
```

*Cause.* The text says that the tests are still running, but the `status` field is what decides. A `tool_result` block with `status: "running"` is a running result, and it leaves the call open. Any other `tool_result` block is a final result, and it ends the call. The block above has no `status`, so it is final. A call is async only when its first result, the one in the `user` message right after the call, is a running result.

*Fix.* Add the field to that first result:

```json
{ "type": "tool_result", "tool_use_id": "toolu_01", "content": "Started job 12. The tests are still running.", "status": "running" }
```

The call now counts as running until its final result is in `messages`. When the tests finish, send the outcome in another block under the same ID, this time without `status`:

```json
{ "type": "tool_result", "tool_use_id": "toolu_01", "content": "227 passed, 1 failed: test_login" }
```

Seeing `toolu_01` in two results is correct: it appears first in the running result and later in the final one.

*Also check.* The request must declare the wait tool in `tools`, and the tool must be a custom tool that the request defines. Claude Opus 4.8 and newer models support async tools. On an older model, a running result returns a 400 error. No beta header is needed.